A business school lecturer is checking whether an automated industry report will look at a market from enough angles to be useful in a seminar. She opens the prompt for the `/market-trends` command in the research-agent demo of Anthropic's anthropics/claude-agent-sdk-demos repository. It sets out a Trend Analysis Framework with seven numbered parts:

1. Current State of the Market
2. Emerging Trends (Top 5-7)
3. Technology Trends
4. Consumer/Business Behavior
5. Regulatory and Policy
6. Investment and Funding
7. Expert Predictions

Each part carries its own list of points to cover. The framework begins with where the market stands today and ends with what analysts and industry leaders expect, and she can compare those seven headings in `research-agent/.claude/commands/market-trends.md` against her own syllabus.